A systems administrator pushes a damaged `managed-mcp.json` to a lab's machines and wonders whether Claude Code now behaves as if the lab delivered no MCP servers.

It does not. The sec-default mod refuses a `tool.register` call from the `user` tier, where a person's plugins sit, when the tool would read as one from an organization's server. When the file is present and cannot be read whole, the policy read marks it `managedMcpServersUnreadable`. Every such registration is refused while the mark stands, and the file's servers are never taken for none.

The only other readers of the mark are `tool.list` and `tool.offer`, so a person's plugins still load and still set what is not pinned. Warnings are a separate matter. A server the file names and the engine dropped with a warning is still named, and a warning about a server that loads is no failure.